**Three ways a round can split, and what happens to the edit**

*I run `/claude-api hillclimb` on my Claude-powered app. After each round I have a train score and a test score. How do those decide whether the edit survives?*

Compare the direction each split moved. Train holds the cases the analyzer (the subagent that studies failures) reads; test is the split that measures the real result.

- Train up, test unchanged: the edit overfit, so revert it and try another angle.
- A regression that hits train too: revert before the next round starts, so nothing gets stacked on a bad edit.
- Train down, test up: at low rep counts this counts as noise. The edit stays only if a second run shows the same pattern.